**So group configuration in the Zoom Users API is split over a few paths, each read with GET and updated with PATCH. Have I got that?**

You have. The Zoom plugin's Users API reference, in Anthropic's knowledge-work-plugins repository, lists three such paths, and every one pairs GET for reading with PATCH for updating:

```
/groups/{groupId}/settings
/groups/{groupId}/lock_settings
/groups/{groupId}/settings/registration
```

The first holds a group's settings (operation IDs `getGroupSettings` and `updateGroupSettings`). The second is for locked settings (`getGroupLockSettings` and `groupLockedSettings`). The third is for a group's webinar registration settings (`groupSettingsRegistration` and `groupSettingsRegistrationUpdate`). Locked settings sit directly under the group's path, whereas registration settings are nested under `settings`.